**IDC Quanta: an overview of the plugin**

IDC Quanta is a plugin that appears in the Claude marketplace, at claude.com/marketplace/plugins/idc-quanta. Its listing describes it as bringing two kinds of work into Claude: IDC market intelligence and technology sourcing. According to the listing, both are grounded in live IDC data, and they come with cited sources. Use of the plugin requires an IDC subscription.

Under the heading "What's included", the marketplace listing names a single item. That item is called `idc-quanta`, in lowercase with a hyphen, the same string that ends the listing's web address. Its description repeats the plugin's scope: IDC market intelligence and technology sourcing, grounded in live IDC data.

The market intelligence side of IDC Quanta is a set of subjects that a user can ask Claude about. One group concerns a market as a whole: its size, its growth and the forecasts for it. A second group concerns vendors, and covers their revenue, their share and their rankings. A third group is spending, which the listing gives as IT spending and vertical spending. The remaining two subjects are MarketScape positioning and competitive strategy.

The subscription condition covers all of these subjects. A person who wants to ask Claude about vendor rankings or a market forecast through IDC Quanta needs an IDC subscription, as does a person asking about spending, MarketScape positioning or competitive strategy.